**Who receives a prompt, and who does delegated work**

When code built on the Claude Agent SDK for Python calls `await client.query("Do the thing")`, the prompt goes to one agent, known as the main agent. That agent can have workers of its own, which are started through the `Task` tool and whose context is isolated. These workers serve the main agent, and the SDK's term for them is sub-agents.